`Anthropic::VertexClient` and `Anthropic::GoogleCloudClient` are separate classes in the Anthropic Ruby SDK, and each one maps to a different Google Cloud offering. The first connects to Claude Models on Google Cloud (Google managed). The second, which is in beta, connects to Claude Models on Google Cloud (Anthropic managed). They share a dependency: neither works from the `anthropic` gem without the `googleauth` gem, so an application using either class adds both gems.

```bash
bundle add anthropic
bundle add googleauth
```